An actor who creates a Claude Code agent proxy credential may be authorized across the whole organization, by the Claude Tag management permission, or for one Slack channel. The channel route has two forms: holding the per-channel `claude_tag_channel:manage` permission, or being directly assigned as the channel's manager, a case marked by `via_account_assignment` being true. The Compliance API's `ccr_agent_proxy_credential_created` activity reports true for the organization-wide route and false for both channel routes in `via_full_manage`, a field of its optional `authorization_basis` object.